**Decision guide: acting on a response for an RBAC Group's Claude Code managed settings**

The Get RBAC Group Claude Code Managed Settings endpoint of the Claude API is available in beta, to Claude Enterprise organizations only, as part of the Claude Code Managed Settings API. Three questions sort out what a response means.

**Did the call succeed?** A success returns a `BetaClaudeCodeRBACGroupManagedSettings` object holding `type`, `created_at`, `rbac_group_id`, `rbac_group_status`, `settings` and `updated_at`, with `type` fixed at `claude_code_rbac_group_managed_settings`. A failure may be one of the general HTTP errors, or it may name one of these values in `error.details.error_code`:

| Code | HTTP status |
|---|---|
| `cmek_feature_unsupported` | 400 |
| `cmek_key_disabled` | 400 |
| `rbac_group_managed_settings_not_found` | 404 |

**Does the group still exist?** Look at the `type` inside `rbac_group_status`, which is a `BetaClaudeCodeRBACGroupStatus`.

| Value | Meaning | How to treat it |
|---|---|---|
| `active` | The group is one of the organization's RBAC Groups. | Go on to the settings. |
| `deleted` | The group is no longer one of them. | Expect its settings to remain in `rbac_group_order` without matching any member. |
| `unknown` | The check cannot be done right now. | Assume neither active nor deleted. |

**Can the settings be read?** A map in `settings` is the group's settings document. A `null` there means that the document has become unreadable, and the remedy is to replace the document.

The last two questions are answered by separate fields. `rbac_group_status` speaks to the group's membership in the organization, and `settings` speaks to the document, so code should test both.